A podcast-transcript tagger written in Python sends its Claude requests to the staging Google Cloud project, although the developer has set `GOOGLE_CLOUD_PROJECT` to production. The code passes no project when it creates the client, so he needs to know where the value comes from.

The beta SDK client for Claude Models on Google Cloud (Anthropic managed), `AnthropicGoogleCloud` in Python, resolves the project ID in a fixed order when none is passed:

1. `ANTHROPIC_GOOGLE_CLOUD_PROJECT`
2. `GOOGLE_CLOUD_PROJECT`
3. The project that Application Default Credentials reports, if both variables are unset and the credential type carries one

A leftover `ANTHROPIC_GOOGLE_CLOUD_PROJECT` naming staging would take priority over his setting. He can unset it or point it at the intended project:

```bash
export ANTHROPIC_GOOGLE_CLOUD_PROJECT="my-project-id"
```

The third step is conditional, so it supplies a project only for credential types that include one.